The `/plugin` command in Claude Code has two tabs that help you judge a plugin's footprint. Before you install, open the plugin from the **Marketplaces** tab; plugins in Anthropic's official marketplace show a **Context cost** estimate there. After you install, look at the **Installed** tab, where the **Not used recently** group lists plugins you could turn off.